The cold-start-interview skill, invoked as `/law-student:cold-start-interview`, is the setup interview for the law-student plugin in Anthropic's claude-for-legal GitHub repository. Its scripted opening has Claude tell the student: "I'm going to help you study. Not by giving you answers — by making you work for them. But first I need to know how you work. Ten to fifteen minutes." The interview that follows gathers information about how that particular student studies.